`transcripts[].user_profile_id` is the field a platform matches to verify that it has found all of a customer's Enterprise Frontier Safeguards (EFS) Safety Cases. Its spelling is `transcripts[].userProfileId` in Java, `transcripts[].userProfileID` in PHP, and `Transcripts[].UserProfileID` in C# and Go. The check is needed because the `user_profile_id` query parameter (Java `userProfileId`, PHP `userProfileID`, C# and Go `UserProfileID`), which narrows a Safety Case poll to one customer, can miss a case. To run the check, the platform lists Safety Cases without the parameter and compares this field with the customer's user profile ID.